At a small events company, product designer Leila has drawn a fully branded meeting screen for the Android app. The developer has not yet managed to get anyone into a call reliably, and Leila asks whether her design should be built now.

The Meeting SDK Android runbook in the partner-built Zoom plugin for Claude advises waiting. Under its first check, on the integration surface, it says: "Choose default/full UI first, then move to custom UI after stable join/start."

In practice, the developer begins with the default, full interface of the Zoom Meeting SDK and gets joining a meeting or starting one to work stably there. Only when that is dependable does the team move to a custom UI such as Leila's. Her branded screen is the second stage, and stable join/start is the condition for beginning it.